**Q: Our reviewers handle Safety Cases under Enterprise Frontier Safeguards. I figured batch requests land in their queue like everything else?**

They don't. In a Claude Platform workspace that uses Enterprise Frontier Safeguards (EFS), where your team reviews Safety Cases instead of Anthropic's team, your team can't review Batch API requests.

Anthropic stores the batches itself. That's true whether Anthropic Human Review, the review of automated safety monitoring findings by Anthropic's approved reviewers, is on or off, and EFS workspaces are included.

A separate restriction may apply as well: an organization with a Legacy Zero Data Retention (ZDR) arrangement can't use the Batch API with Anthropic Human Review off, even in workspaces that moved to EFS.